CLAUDE.md files hold project instructions, and in a Claude Agent SDK session Claude Code adds the ones loaded by `settingSources` to the conversation as a system reminder, a context message sent alongside your code's prompts. The file contents do not arrive bare. Claude Code puts an introductory line in front of them, and that line tells Claude the instructions override default behavior.